Seeing how severe an error is, how much it affects users and where its issue sits in Sentry is possible from inside Claude Code through severity indicators, user impact metrics and direct links to Sentry issues. These accompany the real-time access to error data that the Sentry plugin provides, as its marketplace listing on claude.com describes.